**Async tools in Inference hooks transcripts**

Async tools let an application answer a tool call right away and send the tool's output after the conversation has moved on. In an Inference hooks transcript (Claude Enterprise only), the immediate answer and the late output each arrive as a `tool_result` block, so several blocks can have the same `tool_use_id`. The API can also add short text for Claude, such as a header in a result or a prefix on each line of late output. An AI security server rule that depends on the start of a line, or spans lines, can miss that output. Match inside a line where you can.